You need a per-environment list of endangered sessions before upgrading self-hosted Claude Managed Agents on Kubernetes from 0.16.0 or earlier, since `/workspace` volumes of sessions that were deleted or lost in a restore can be deleted permanently. The dispatcher, which manages an environment's sandboxes, logs these sessions at 5-minute intervals, naming each one after `session_id`. With the old release running, change `cma` to each environment's namespace in turn, and rerun later if a session is absent:

```bash
kubectl -n cma logs deployment/cma-dispatcher --since=6m \
 | grep "could not check the claim's session" | grep "403 Forbidden"
```